**Images in tool results and streamed tool calls in anthropic-sdk-typescript**

Putting an image into the result of a tool became possible in Anthropic's TypeScript SDK on 2024-05-16, when image block params were accepted inside `tool_result.content`. From that date `tool_use` blocks could also be streamed, and requests gained a parameter named `tool_choice`. These three additions, made while tool use was still a beta, form version 0.21.0.